**Our monorepo packages each have their own lint and type-check setup. Can Claude Code run the appropriate one once Claude has changed a file?**

Yes, use hooks, the Claude Code feature for automating actions. In a monorepo or a large single-tree codebase, hooks can run linters or type-checkers on a per-directory basis after Claude edits files. An edit under `packages/api/` could be followed by that package's type-checker, for example, while an edit under `packages/web/` gets the linter for that directory. This works as a refinement once the scoping configuration is in place, such as per-directory CLAUDE.md files, `Read` deny rules and sparse worktrees, which control what Claude sees.